During a review, the stress test fails to return while the other risk results arrive normally, and a regional advisor worries the whole risk write-up is lost. The portfolio-rebalance-review skill in Anthropic's Claude for Financial Advisors plugin is written to prevent that. It folds the Step 2b analytics into the drift analysis's Risk & Scenario Analysis section as three reads that can each be omitted independently: **Volatility & risk drivers**, **Stress test impact** and **Allocation vs. closest model**. A read that didn't come back is omitted on its own and never drags the other two out. In the advisor's case, the section keeps the volatility read and the closest-model comparison and leaves out only the stress test impact. The skill also bars Claude from computing its own stress figure as a substitute.